Which prompt does a week-old chat get after two releases have shipped? For preserved thinking on the Claude API, neither the newest release nor the original one is automatically right. The chat's most recent thinking came after whichever version it last used successfully, so reverting to something earlier invalidates that thinking. Fresh chats start on the new release. Old chats still receive safety changes, such as a withdrawn tool or a revised instruction, and they lose any secret, injected text or personal data that has to be deleted. Otherwise each keeps the `system` and `tools` of its last successful request.